Three volunteers are building tools for a community radio station, each in a favorite language: a PHP schedule page, a Ruby playlist manager and a Rust transcript indexer. They agree to use Claude through Google Cloud and compare notes on what to install.

For Claude Models on Google Cloud (Google managed), each of these languages installs the Anthropic SDK plus one companion package.

PHP adds `google/auth` in the same command:

```bash
composer require anthropic-ai/sdk google/auth
```

Ruby adds the `googleauth` gem:

```bash
bundle add anthropic
bundle add googleauth
```

Rust enables the `vertex` feature and adds `tokio` with two features:

```bash
cargo add anthropic --features vertex
cargo add tokio --features macros,rt-multi-thread
```

Afterward, the PHP page uses `Anthropic\Vertex\Client`, the Ruby manager uses `Anthropic::VertexClient` and the Rust indexer uses `vertex::Client`.